**Prompt review: the activity panel of a slide-building agent on Claude Opus 5**

The product shows users a narrow side panel of progress messages while Claude Opus 5 builds spreadsheets and decks. The draft system prompt is long, and its only guidance on communication is this:

```text
Don't be chatty. Don't post useless updates.
```

**Comment 1: state the cadence.** Claude Opus 5 narrates readily in agentic sessions, and its per-message output is often longer than prior models'. To reduce narration, describe the rhythm and shape you want: a single sentence before the first tool call, a brief update only on an important finding or a change of direction, and a closing message whose first sentence answers "what happened" or "what did you find."

**Comment 2: show the style.** Both draft sentences are prohibitions. Positive examples tend to be more effective with Claude Opus 5 than instructions about what not to do. Describe a good update and include a sample, such as "The March tab uses a different currency, so I'm converting it before charting." Use the same method if the team later wants more narration.

**Comment 3: add a conciseness instruction.** For chat replies, a short line is effective on Claude Opus 5: keep responses focused, brief, and concise, keep disclaimers and caveats short, and give a high-level summary unless an in-depth explanation is requested. Since this prompt is long, add a reminder near its end:

```text
<tone_preference>
Keep outputs reasonably concise.
</tone_preference>
```

**Comment 4: the template is missing.** Claude Opus 5 produces well-structured slide decks and handles complex, multisheet spreadsheets with non-trivial formulas. It should be prompted with any specific styles or templates it must follow, so include the company deck template.